Which clauses in an agreement matter most depends on who is signing it. A Series B startup with limited budget flexibility, for instance, may care most about not being trapped in a vendor deal it can't exit. So that Claude can single out the terms that count in a particular case, the person asking for a review shares more than the contract file: they also describe their business circumstances and name the parts of the contract that worry them.